**Q:** My mock server returns 500, and a single `client.Messages.New()` call in my Go test hits it three times. Did I write a loop by accident?

**A:** No, those are the Anthropic Go SDK's built-in retries. By default it retries certain errors up to two times, so one call can make three attempts in all. For most methods, `client.Messages.New()` included, the retried failures are connection errors, timeouts, 408 Request Timeout, 409 Conflict, 429 Too Many Requests, and 5xx server errors. Your 500 falls in the last group.

Some create methods, such as `client.Beta.Agents.New()`, are retried in fewer cases to avoid duplicate resources: only on a 429 or when the SDK can't connect and never sends the request. To get one attempt in your test, pass `option.WithMaxRetries(0)`.